A review launched in a Claude Code session whose shell has moved elsewhere can come back with an error about that move. Open a fresh session inside the repository that should be reviewed to recover. Both `/ultrareview` and `/code-review ultra` can produce this error, and you can recognize it by the phrase `but its shell has moved to` within the message text.